The client-side fallback middleware in the Claude SDKs takes a request that Claude refused and retries it on the models the developer has listed. The feature is in beta. It stays inactive under two conditions. First, a call made outside the beta namespace passes through untouched, so requests must go through a beta Messages method such as `client.beta.messages.create`. Second, an empty fallback list turns the middleware off. Either condition alone is enough to leave every refusal without a retry.